**`ClaudeSDKClient` or `query()`: which one?**

*I've been reaching for `ClaudeSDKClient` for every step of my Python Claude Agent SDK pipeline because it feels like the "real" interface. Is that necessary?*

It isn't. `ClaudeSDKClient` suits conversations, and `query()` suits one-shot calls. The Claude Cookbook vulnerability detection agent (April 22, 2026) shows the split. Its threat model runs as a bootstrap turn followed by an interview, and the interview needs the bootstrap turn in context, so that stage uses a multi-turn `ClaudeSDKClient` session.

Find, triage and report don't depend on each other's tool transcripts, so each is a simpler stateless `query()` call. Whatever text a later stage needs, such as the raw findings, is inserted into its prompt. Ask whether a step needs earlier turns in context, and choose accordingly.